**Q: Our company deploys `managed-mcp.json` for Claude Code. Can we still have claude.ai connectors and Claude in Chrome working next to it?**

Yes, and each has its own setting. `allowAllClaudeAiMcps` loads the claude.ai connectors that Claude Code fetches itself alongside a deployed `managed-mcp.json`. `allowClaudeInChromeWithManagedMcp` lets the built-in Claude in Chrome server run alongside that same deployed file.

Both are MCP (Model Context Protocol) settings with the `Managed` scope, so they go only in the settings your organization deploys. Developers can't place them in `~/.claude/settings.json`, `.claude/settings.json`, or `.claude/settings.local.json`. If you are a developer who needs either feature, ask whoever maintains your organization's managed Claude Code settings to add the matching key.